**Q: Is Anthropic's human review a switch I can flip myself for a workspace through the API?**

There is a setting for it, but turning review off needs Anthropic's approval. In the Claude API's Update Workspace call (`POST /v1/organizations/workspaces/{workspace_id}`, beta organization API), `inference_data_privacy.human_review` determines whether Anthropic's human review applies to the Workspace from now on. Its `type` is `"enabled"` or `"disabled"`, and `disabled` is the value that requires approval.

```json
{
  "inference_data_privacy": {
    "human_review": {"type": "disabled"}
  }
}
```

Send the `anthropic-beta` value `efs-2026-10-01`, and authenticate with an OAuth token or an API key that belongs to a user or a service account, because an Admin API key can't set this member. Omitting `human_review` leaves it unchanged, and it cannot be null.